A developer is building an add-on for her team and loads it into Claude Code from a folder on her own machine. She has set Claude to accept file edits, yet when she asks it to tweak the add-on's own files, it stops and asks for approval.

Her add-on is a plugin loaded from a local marketplace folder, and the pause is expected. Claude Code 2.1.339 (December 7, 2026) changed edits to such a plugin to ask first. The change applied in two permission modes: default mode and accept edits mode. Being in accept edits mode therefore doesn't let these particular edits through unasked.

While she develops the plugin in either mode, she should stay nearby and approve the edits to it when Claude Code asks. Running `claude --version` confirms whether she has 2.1.339 or later.